The SMTP server that a self-hosted Claude Managed Agents server uses for risk detection alerts has to meet two conditions. It must offer STARTTLS with a certificate that the Claude Managed Agents server trusts, which can be arranged by trusting your own certificate authority. It must also be reachable directly on port 587, unless you configure another port with `mail.port`. The server connects only with STARTTLS and doesn't start if the port is set to `465`.